Claude Haiku 3, whose model ID is `claude-3-haiku-20240307`, is a retired model on the Claude API. Anthropic retired it on April 20, 2026, and all requests to it now return an error. For applications that still name this model in their requests, the recommended upgrade is Claude Haiku 4.5.